**Our CRM wasn't connected when I ran the estate brief in Claude for Financial Advisors. Will Claude keep trying it, and what if I hook it up a few minutes later?**

Claude is told not to retry. In the estate-and-tax-brief skill, a `NOT CONNECTED` return falls under the Connector Placeholder Convention, where Claude rather than the subagent makes the manual-fallback offer. The read is never retried by re-dispatching the same extractor. The four reads fire in one message, and a system that was unreachable then doesn't become reachable by firing the read again, so a second dispatch would return `NOT CONNECTED` at the same cost. If you connect the CRM later in the conversation, the skill treats that as a fresh request rather than a retry.